**After renaming a group in the identity provider**

Renaming a group in the identity provider (IdP) creates a mandatory follow-up task for any Claude Enterprise organization that provisions users through SCIM. The IdP now holds one group name while Claude.ai is configured with another, and that mismatch cuts off the group's members until the mappings are updated. An admin must therefore re-sync the renamed group. To do it, open Organization settings, go to Organization and access, then User provisioning, then SCIM directory sync, and use Sync.